A legal-drafting tool on the Claude API runs with thinking on, and its developer wants contract clauses to come back sooner. She cuts `max_tokens` to a small number, expecting shorter replies, and some requests now end with no clause at all. The cause is what the parameter counts. With thinking on, `max_tokens` covers the model's thinking and its tool calls as well as the visible text, so a low cap can be used up before any answer is written. It is also a stop, meaning a limit that the API enforces on a single response and that the model can't see. The fix is to set `max_tokens` above what healthy replies need and treat it as a backstop against runaway output, not as a knob for tuning latency.